**`prod-eks-uswest2`: a sample EKS issuer**

`prod-eks-uswest2` is an example federation issuer for Claude API Workload Identity Federation, and it shows the three fields to supply: `name`, `issuer_url` and `jwks`. Discovery mode suits `jwks` because EKS issuers expose a public JWKS endpoint. The `issuer_url` must be exactly the `iss` claim found in the cluster's tokens. An issuer record like this covers one cluster, so each additional EKS cluster gets its own.

```json
{
  "name": "prod-eks-uswest2",
  "issuer_url": "https://oidc.eks.us-west-2.amazonaws.com/id/6FA42E7BFDE8549CB...",
  "jwks": { "type": "discovery" }
}
```